**JPEG and lossy WebP as inputs to Claude vision**

JPEG and WebP in lossy mode are compression formats that make Claude API requests smaller, and smaller requests can lower latency. Their cost is artifacts, which can harm the performance of any Claude model, Claude Opus 5.6 included. The risk is greatest when an image goes through several compression passes. Heavy JPEG compression, for instance, can leave text difficult to read. To confirm that the settings suit the task, a developer should open and inspect the exact images that the application sends to the API.